An in-house counsel at a company with offices in two countries needs to look into an employment question, but only under the law of one of them. Research that mixes rules from several places would not help him.

The Legora plugin for Claude fits this task. It works through the Legora MCP server, the component that connects Claude to Legora. According to Legora's listing on the Claude marketplace, that server supports two kinds of work: legal questions, and jurisdiction-scoped research, meaning research limited to a particular jurisdiction. The listing attaches a condition: the server uses Legora's legal research capabilities "where available." The counsel should therefore not assume that those capabilities cover every jurisdiction he might name, including the one his question concerns.